Someone who can spare only a few minutes at a time can still finish a whole lesson when no lesson is shorter than 2 minutes or longer than 7. Practice dominates the format, since the majority of lessons have the learner working directly in Claude. This is how Claude Academy structures its beta course AI Fluency for Scientists.